**Q: Does research-read in Claude for Financial Advisors pick its own topics and search all my research platforms together?**

No to both parts. `research-read` searches for the topics that a skill hands it, so the calling skill decides what gets looked up. It also searches one connected research platform, meaning an asset manager's published research; Capital Group is one example. For each topic it was given, `research-read` returns the findings as finished entries. Like the rest of the Claude for Financial Advisors plugin, it gathers and presents information, and the advisor exercises judgment and gives the advice.